A marketing operations manager has a weekly report that Claude prepares on a schedule inside a project. IT has announced a temporary halt to all timed jobs, and she is about to copy her setup into a text file in case it gets wiped.

In Claude Desktop on 3P, that halt is the managed-configuration key `scheduledTasksEnabled` turned off. Existing scheduled tasks are kept, not deleted, and they run again when the key is turned back on.

The real risk lies elsewhere. While the key is off, those scheduled tasks no longer keep their project's chats and tasks from being deleted under a retention period. If her organization uses one, the project's older chats and tasks are what she should think about saving before a long pause.